Tractors and trailers at an equipment-rental yard each have an inspection checklist file. Files for sold machines get deleted, and the manufacturer's master lists cannot be written to. The developer's handler answers both problems with an empty string, which tells Claude nothing about what went wrong.

The text editor tool (`str_replace_based_edit_tool`) lets Claude request file operations that the application then performs, and these two access failures deserve distinct messages. If Claude tries to view or modify a file that doesn't exist, an example text is "Error: File not found". If permissions block creating, reading or modifying a file, the example is "Error: Permission denied. Cannot write to file." Either one goes in a `tool_result` block marked `"is_error": true`, inside a user message:

```json
{
  "type": "tool_result",
  "tool_use_id": "toolu_01A09q90qw90lq917835lq9",
  "content": "Error: File not found",
  "is_error": true
}
```